# Design note: accepting ID-JAGs in an MCP Authorization Server

**Context.** Under the Enterprise-Managed Authorization extension of the Model Context Protocol (MCP), an enterprise identity provider (IdP) issues an Identity Assertion JWT Authorization Grant (ID-JAG), and the MCP client presents it to the MCP Authorization Server in return for an access token. This note covers the authorization server's four duties.

**Metadata.** Two values are added to the server's metadata to advertise support, alongside any entries already present:

```json
{
  "authorization_grant_profiles_supported": [
    "urn:ietf:params:oauth:grant-profile:id-jag"
  ],
  "grant_types_supported": [
    "urn:ietf:params:oauth:grant-type:jwt-bearer"
  ]
}
```

**Validation.** Each ID-JAG from the enterprise IdP is validated before an access token is issued. The typical approach verifies the JWT signature against the IdP's JWKS endpoint, then checks three properties of the token: audience, issuer and expiration.

**Permissions.** The token's claims, which include scope and resource information, tell the server who the employee is and what that person can access. Authorization logic is written in terms of those claims.

**Account linking.** A subject claim is present in every ID-JAG, while an email claim is present only in some. The subject claim therefore serves as the primary stable identifier for the user. Email is the fallback, used to match accounts that were created before enterprise-managed authorization was configured.

**Compatibility risk.** The ID-JAG definition lives in draft-ietf-oauth-identity-assertion-authz-grant, from the IETF OAuth working group. Products do not all follow the same revision of that draft, so the revision targeted by each IdP vendor has to be looked up in that vendor's documentation.